A count of 22+ structured skills, across 9 operational domains, is the figure given for one database plugin in the Claude plugin marketplace. Among the domains are security and governance, operations and lifecycle, observability and diagnostics, and onboarding and migrations. The plugin with these numbers is the CockroachDB plugin for Claude Code, which connects Claude Code directly to CockroachDB clusters.